`cmek_key_disabled` and `cmek_key_network_blocked` share one meaning in the Claude Messages API: the organization's key management service (KMS) refuses Anthropic. A third error, `cmek_key_unreachable`, signals something else, namely that Anthropic can't reach the KMS. CMEK stands for customer-managed encryption key. You read these errors from a request sent in a workspace that uses the key, such as when testing workspaces after an `external_key.failed` event from organization webhooks (beta).